# Decision guide: which official MCP extension fits the need?

Six official extensions exist for the Model Context Protocol (MCP), and each has an identifier. Start from the need below that matches yours.

**People should interact with something visual inside the chat.** Choose MCP Apps, `io.modelcontextprotocol/ui`. It delivers interactive HTML interfaces that render inline in the conversation. The identifier ends in `ui`, not in the extension's name.

**A program must authenticate with no person present to sign in.** Choose OAuth Client Credentials, `io.modelcontextprotocol/oauth-client-credentials`. It handles machine-to-machine auth without an interactive user login.

**An organization wants access decided in one place.** Choose Enterprise-Managed Authorization, `io.modelcontextprotocol/enterprise-managed-authorization`. Access control is centralized through the enterprise identity provider (IdP).

**A client should find skills and load them.** Choose Skills over MCP, `io.modelcontextprotocol/skills`. With it, a client discovers skills and reads both their instructions and their supporting files.

**An operation runs for a long time.** Choose Tasks, `io.modelcontextprotocol/tasks`, which provides asynchronous task execution for long-running operations.

**A client should learn when something happens upstream.** Choose Events, `io.modelcontextprotocol/events`. The client subscribes to upstream events and receives them by poll, push or webhook.

Two pairs deserve a closer look. Tasks concerns executing a long operation asynchronously, while Events concerns subscribing to upstream occurrences. Among the auth extensions, Client Credentials removes the interactive login for machines, while Enterprise-Managed Authorization puts access control with the IdP. Whichever extension you pick, it takes effect only when both client and server declare it in the `extensions` field of their capabilities.